Before a major launch, a team lead wants Claude Code's review of a large change to list every problem it finds. On ordinary days he would prefer a shorter list. He has been rerunning the review in the hope that more issues surface.

The `/code-review` command has an option for this. Claude Code 2.1.288, released on October 2, 2026, added `--max-findings <n>|all`, which reports more or fewer findings than the usual limit. He passes a number or the word `all`:

```
/code-review --max-findings all
/code-review --max-findings 5
```

The choice is sticky. It is reused on later reviews until he resets it, so a review asked for with `all` before launch leaves that setting in place afterwards. To return to the usual limit he runs:

```
/code-review --max-findings default
```